Two laptops run the same Ruby event-ticketing app, which calls Claude Opus 4.6 on Amazon Bedrock, yet they send requests to different AWS regions. The code creates its client with no arguments, and the developers can't see why the machines differ.

In Anthropic's Ruby SDK, a bare `Anthropic::BedrockClient.new` takes its region from the `AWS_REGION` environment variable, so each machine's setting decides. Passing `aws_region:` fixes the region in code:

```ruby
require "anthropic"

client = Anthropic::BedrockClient.new(aws_region: "us-west-2")

message = client.messages.create(
  model: "us.anthropic.claude-opus-4-6-v1",
  max_tokens: 256,
  messages: [{role: "user", content: "Hello, world"}]
)
```

An explicit region suits this model ID because `us.` selects the US regional endpoint (CRIS) on `bedrock-runtime`, which needs a covered region such as `us-west-2`. Using `global.anthropic.claude-opus-4-6-v1` instead gives global cross-region inference. Models numbered 4.6 or lower don't support API version `2026-10-21` on Bedrock, so the team pins an SDK version from before that default.